An account manager named Jorge has been counting on an invoicing integration for months. The product lead, Ayesha, has just pushed it down the list and is tempted to let him discover this in the next shared planning document.

The roadmap-update skill in Anthropic's product-management plugin advises otherwise. Its fifth and last step for communicating a roadmap change is to acknowledge impact, which means saying who is affected and how. The step includes this sentence: "Stakeholders who were expecting deprioritized items need to hear it directly." A deprioritized item is one moved down to make room for other work.

For Ayesha, that means telling Jorge herself. The skill's earlier steps give her the content of the conversation: what is changing, what new information drove the decision, what tradeoff was made and what the new plan looks like.